**The `claude_args` input of Claude Code Action**

`claude_args` is the Claude Code Action input for fine-tuning behavior in specialized use cases, documented under "Advanced Mode Control" in `docs/experimental.md`. The example there combines `prompt: "Review this PR"` with a multi-line `claude_args` value holding two flags, `--max-turns 20` and `--system-prompt "You are a code review specialist"`.

```yaml
- uses: anthropics/claude-code-action@v1
  with:
    prompt: "Review this PR"
    claude_args: |
      --max-turns 20
      --system-prompt "You are a code review specialist"
    anthropic_api_key: ${{ secrets.ANTHROPIC_API_KEY }}
```